**What the cart is in the ACME Tickets storefront**

In the entertainment demo of anthropics/commerce-agents, the cart consists of the ticket holds that are currently live for the session. Fee itemization comes from `get_disclosure`, and resale rows come with a value score attached. These three behaviours belong to the demo's `StorefrontBackend`, a class named `MockTicketing` that is defined in `api/mock_ticketing.py`.